**The 1099-K note for PayPal and Stripe in tax-season-organizer**

The connector query guide of tax-season-organizer, a skill in Anthropic's Small Business plugin, includes a note on the 1099-K, a form that payment processors issue themselves. According to the guide, PayPal issues a 1099-K to any recipient who receives USD 600 or more in goods and services payments, and Stripe likewise issues one to contractors above the threshold. Claude is told to flag this in its output. The accountant determines whether the business must also issue a 1099-NEC or can rely on the processor's 1099-K.